**`workspace_id` as a check in `provider "anthropic"`**

`workspace_id` sits beside `organization_id` and is optional on the Claude API:

```hcl
provider "anthropic" {
  organization_id = "00000000-0000-0000-0000-000000000000"
  workspace_id    = "wrkspc_00000000000000000000000"
}
```

The Anthropic Terraform provider compares this value with the workspace that the credential acts in and errors when they differ. It doesn't use the value to choose a workspace, except with a personal or service account key scoped to the organization, which acts in the workspace named here. Look up IDs under Workspaces in the Claude Console.